A customer of a smart thermostat maker describes a heating fault to the company's Claude support chatbot, leaves the page to look up the device model, and comes back. The chatbot greets them as a stranger, and the whole explanation has to be typed again.

What the deployment lacks is context retention, which means maintaining the conversation's context when a user navigates away and later returns. It is important for continuity in conversations.

Context retention is one of the characteristics that the HTTP service wrapping a Claude support chatbot could have, for instance a service built with Flask or FastAPI. The developer implements it there, so the returning customer can pick up the discussion of the fault. If the chatbot streams its answers, a related step is saving each full response so that the customer can still view it afterward.